**Decision guide: does the C# LSP plugin fit a project?**

The Claude plugin marketplace on claude.com lists C# LSP (csharp-lsp), a plugin that brings a C# language server into Claude Code to give it code intelligence for C# projects. A language server is a program that analyzes code and supplies results such as errors and definitions. Four questions help decide whether the plugin fits.

**What platform does the code target?** The listing names both .NET Core and .NET Framework as supported.

**How is the code organized?** Multi-project solutions are supported, so a codebase that spans several projects is within the plugin's stated scope.

**Do the listed features match the need?** The listing gives these as key features:

- automatic detection and reporting of errors
- go-to-definition, which jumps to where a symbol is defined
- find references, which locates where a symbol is used
- code formatting with .editorconfig support
- smart suggestions that draw on the project's context

A team that keeps its formatting rules in an .editorconfig file should note the fourth item.

**Can the machine meet the requirements?** .NET SDK 6.0 or later is needed. The csharp-ls language server also has to be installed alongside the plugin, with either `dotnet tool install --global csharp-ls` or `brew install csharp-ls`. A developer whose SDK is older than version 6.0 has to move to 6.0 or later to meet the stated requirement.